`/rooms/locations/{locationId}` addresses a single location in the Zoom Rooms API and supports three methods. `GET` gets the Zoom Room location profile (`getZRLocationProfile`), `PATCH` updates that profile (`updateZRLocationProfile`), and `DELETE` deletes the location (`deleteAZRLocation`).

```
GET    https://api.zoom.us/v2/rooms/locations/{locationId}
PATCH  https://api.zoom.us/v2/rooms/locations/{locationId}
DELETE https://api.zoom.us/v2/rooms/locations/{locationId}
```

The Zoom plugin's `rooms.md` reference in anthropics/knowledge-work-plugins places all three under the Zoom Rooms Location tag.